A program that reads Claude Code's message stream and needs the session's state can receive it in `session_state_changed` messages. To have them included, set the environment variable `CLAUDE_CODE_EMIT_SESSION_STATE_EVENTS` to `1`. There is a precondition on how Claude Code runs: either use the Agent SDK, or pass the flags `--print`, `--output-format stream-json` and `--verbose` together.

```json
{
  "env": {
    "CLAUDE_CODE_EMIT_SESSION_STATE_EVENTS": "1"
  }
}
```